**Code review: `generate_prompt_with_self_improvement`**

Under review is the retry function from the Claude Cookbook's Text to SQL guide (Python, published September 23, 2024). `generate_sql` gets Claude's response to a prompt, and `generate_prompt_with_rag` builds a prompt from schema columns retrieved for the question. Progress prints are omitted below.

```python
def generate_prompt_with_self_improvement(query, max_attempts=3):
    feedback = None
    sql = None
    for attempt in range(max_attempts):
        if attempt == 0:
            prompt = generate_prompt_with_rag(query)
        else:
            prompt = f"""
            The previous SQL query resulted in this error: {feedback}
            Analyze the error and provide an improved SQL query.
            Original query: {sql}
            Explain your changes in <thought_process> tags and provide the corrected SQL in <sql> tags.
            """
        response = generate_sql(prompt)
        sql = response.split("<sql>")[1].split("</sql>")[0].strip()
        success, result, feedback = execute_sql_with_feedback(sql)
        if success:
            return sql, result
    return None, None
```

**Prompt branching.** Attempt zero uses the retrieval prompt, while later ones carry the error message and the failed SQL. The label "Original query" refers to that failed SQL; the user's question and the schema are not repeated. Both prompts request `<sql>` tags, so one parsing line serves every attempt.

**Parsing.** The two `split` calls isolate the text between `<sql>` and `</sql>`, and `strip()` removes surrounding whitespace before execution. This line has no `try` around it, so a response lacking an `<sql>` tag raises an error that the loop does not retry.

**Feedback.** `execute_sql_with_feedback` calls `run_sql(sql)`, the guide's SQL executor, inside `try`/`except Exception as e`. Success yields `True, result, "Query executed successfully."` and failure yields `False, None, str(e)`, whose last item fills `{feedback}` on the next pass.

**Meaning of `success`.** The flag records only that execution raised no exception. The rows in `result` are never inspected, so a runnable query that answers the wrong question is returned as is. The guide itself cautions that correctly written SQL might still give the wrong answer.